Deep into an afternoon of debugging a mobile app, Viktor's Claude Code session stops with an error saying the conversation has hit its context limit, the most the model can take in at once. Colleagues tell him their long sessions get condensed automatically. He forgot that he had switched that behavior off weeks earlier.

The feature is auto-compact, and the error message itself now helps him find the cause. Claude Code 2.1.235, released on August 18, 2026, improved the context-limit error to say when auto-compact is off and to point to `/config` to re-enable it.

On that version or later, Viktor reads the error, sees that auto-compact is off, runs `/config`, and turns it back on. On an older version the error would not have carried that hint.